# The default behavior of the Claude Security GitHub Action

The Claude Security plugin for Claude Code includes a GitHub Action that scans code for vulnerabilities. Its default input values describe what a workflow gets when it supplies little more than a credential.

The scan runs on Fable, since `model` defaults to `fable`. Anthropic recommends that choice. It also states that Sonnet 5.5 or Opus 5.5 performs well on smaller pull-request scans and may be worth the tradeoff for development speed, while advising a final Fable scan before merging whenever possible. Fast mode is off (`fast_mode` is `false`); when enabled and allowed, it runs the same model faster at about twice the per-token price.

Effort is set at three points. The scan's tier, `scan_effort`, starts at `medium`, between `low` and `high`. The lead session's `model_effort` starts at `high` on a scale of `low`, `medium`, `high`, `xhigh` and `max`. `change_scan_effort` starts at `low`; its other value, `high`, searches pull requests harder, overrides `scan_effort` there and costs more. Up to 8 scan agents run at once, and `scan_agents` accepts 1 to 256.

The job fails according to `fail_on`, which is `high` unless changed to `confident-high`, `medium`, `any` or `never`. Scheduled and manual runs inherit that value unless `scheduled_fail_on` is given. Suggested fixes are included because `suggest_patches` is `true`; `false` drops them and `later` defers them to a second job.

Access defaults are closed. `scan_drafts` and `dangerously_scan_external_branches` are both `false`, and the job fails for any app not named in the comma-separated `allowed_bots` list. That list should contain only trusted apps and never `*`, because anyone whose text can make a listed app push can steer a scan.